**Combining threshold compaction, a thread and async tools**

A long agent loop might want three things together on the Claude Messages API: a message thread (beta, `message-threads-2026-08-12`) to keep requests small, compaction once tokens pass a threshold, and async tools. The combination works within limits. Threads permit a single form of the compaction edit, the one that the Compaction at a token threshold docs page allows. The thread also can't simply carry on when a `compaction` block arrives while an async call is unfinished, and the conversation must leave it at that point. The edit in question is `compact_20260112`.